To keep engineers from stopping mid-task to justify a more capable model, one payments company managed its Claude spend at the budget level instead of per seat. Engineers chose between Opus and Sonnet by task, with the full 1M-token context window available. Their Claude Code work included a review pass ahead of human review, finding their way through unfamiliar code, changing existing services and writing new code. Anthropic's case study documents this setup at Satispay.